Kenji's overnight transcription job at a podcast network keeps outlasting its Anthropic access token. He asks for a one-hour token and still gets a shorter one.

Token duration is set on the federation rule that mints tokens for the job's external OIDC identity. In the Claude API's Update Federation Rule endpoint, `POST /v1/organizations/federation_rules/{federation_rule_id}`, which requires an `org:admin` OAuth token, `token_lifetime_seconds` replaces that lifetime with a value from 60 to 86400:

```json
{"token_lifetime_seconds": 3600}
```

The setting isn't the only limit. Minted tokens are capped at `max(60, min(this value, 2 × remaining assertion validity))` seconds. If the identity assertion that Kenji's job presents has 300 seconds of validity left, twice that is 600, which is below 3600, so the cap is 600 seconds. The formula never produces a cap below 60 seconds.